**Minimum chunk retrieval in the Claude Cookbook RAG guide**

Minimum chunk retrieval is a property of the system built in the Claude Cookbook's retrieval augmented generation (RAG) guide: it retrieves a minimum of 3 chunks per query. A chunk is a piece of a document, split by heading. This minimum may affect precision scores, which measure the share of retrieved chunks that are relevant. It favors recall, the share of correct chunks that are found, over precision.